After a week of neglecting his books, a dog walker who shares a flat has a short list of chores: log a cash payment from a client, fix a grocery purchase filed under the wrong category, raise his fuel budget, and note a utility bill split with his flatmate. He keeps everything in Orla and wants to know which of these Claude can handle.

All four fall within what the Orla connector for Claude writes, and they are the only four things it writes. The connector records a transaction. It corrects the category, payee or note on an existing transaction. It sets a budget's limit. It records a shared expense. His cash payment is the first, the miscategorized groceries the second, the fuel budget the third and the split bill the fourth. Paying the utility bill is outside its reach, because the connector cannot move money.